`--shutdown-drain-sec` (Claude Code v2.1.299 or later) shapes how a self-hosted environment's orchestrator reacts to `SIGTERM`. The orchestrator exits once the poll it already sent and every hook have finished. If the configured seconds run out first, hooks still running get `SIGTERM` and the orchestrator exits. A second `SIGTERM`, or any `SIGINT`, produces that same result with no waiting. The log line containing `[runner:orchestrator] stop summary:` counts hooks and spawn requests by how each one ended. Claude Code self-hosted environments are in public beta on Team and Enterprise plans.